**Picking a source type for a photo and a memo**

A user message holds a photo and a written memo, and it's headed for a self-hosted Claude Managed Agents server that sends model calls to a cloud provider. Linking to the two files won't work there, since linked content loads only on servers that call the Claude API without a model gateway. Send the content itself instead. For the photo, that means a `base64` source. The memo is a document, so it can go as either `base64` or `text`.